Reading an earlier state of a Delta Lake table in Databricks SQL can be done by date or by version. `SELECT * FROM my_table VERSION AS OF 42` selects by version number, and `SELECT * FROM my_table TIMESTAMP AS OF '2024-01-15'` selects by timestamp. To see the history of the table itself, run `DESCRIBE HISTORY my_table`. Both `AS OF` queries are labelled time travel in the `sql-queries` skill, which belongs to the data plugin in Anthropic's knowledge-work-plugins GitHub repository.